Cowork comes with Claude Desktop for macOS. Downloading and installing the desktop app installs Cowork automatically, so it does not call for an installation step of its own on the Mac. Administrators on Team or Enterprise plans who are planning a Claude Desktop rollout can count Cowork as part of what the macOS installation puts on each machine.